An integration that follows calls through Zoom Smart Embed has seven emitted event types to watch. Ringing, connection and ending are named `zp-call-ringing-event`, `zp-call-connected-event` and `zp-call-ended-event`. Completed logs and recordings are `zp-call-log-completed-event` and `zp-call-recording-completed-event`. A received voicemail is `zp-call-voicemail-received-event`, and the AI call summary is `zp-ai-call-summary-event`. These names come from the Smart Embed Event Contract in the phone skill of the Zoom plugin for Claude, found in Anthropic's knowledge-work-plugins repository.